A bootcamp instructor wants a realistic list of browser-side tools, with versions, to show students how a modern web app is specified. The Canopy build plan offers one. It is the file `prompts/canopy/BUILD_PLAN.md` in Anthropic's repository anthropics/riv2025-long-horizon-coding-agent-demo, which was built for the AWS re:Invent 2025 demo and is no longer maintained.

For Canopy, a JIRA-like project management app, the plan assigns each tool a job. React 18 handles component-based UI development. Vite 6 supplies a fast dev server and optimized static builds. Tailwind CSS v4 provides utility-first styling through the `@tailwindcss/vite` plugin, and React Router v7 handles client-side navigation. State management is divided in two: React Context with `useReducer` covers complex state, while React Query covers server state.